**Q: Which speech model and settings does the Claude Cookbook's Deepgram example use, and what's the actual transcribe call?**

In the Claude Cookbook's Deepgram notebook, published April 10, 2024, the transcription settings are Deepgram's `nova-2` model with `smart_format=True`. They are set through `PrerecordedOptions` from Deepgram's Python SDK and passed to `transcribe_file`:

```python
options = PrerecordedOptions(
    model="nova-2",
    smart_format=True,
)
response = deepgram.listen.prerecorded.v("1").transcribe_file(payload, options)
```

In this code, `deepgram` is the client created with `DeepgramClient(DG_KEY)`, where `DG_KEY` is your Deepgram API key. The `payload` argument is a `FileSource` dictionary, `{"buffer": buffer_data}`, containing the downloaded audio bytes. The `nova-2` name refers to a Deepgram model, not a Claude model. Claude comes in at a later step, when the finished transcript is sent to it to generate interview questions.